Text and visuals should cover 60-80% of every page, and a chart should arrive every 200-300 words within otherwise text-dense writing. Those two figures describe how full the 30-50 page equity research report is meant to look. They appear in the instructions for Report Assembly, the fifth and final task of Anthropic's initiating-coverage skill for equity research.